After a channel reset in the Claude Tag API (beta, Claude Enterprise only), two things deserve a check. A reset clears each setting of a Slack channel, apart from a reply mode, while keeping sessions and memory. First, the channel now inherits whether Claude is on instead of deciding that with its own setting. Second, the channel's own Claude Tag Bundle attachments are handled separately: detach each Bundle if those should go too.